Before proposing that her research lab adopt a way of teaching Claude repeatable routines, Hana, a lab manager, wanted to know who else had taken it up. Her director would ask whether the interest came only from programmers.

Anthropic answered that in the January 29, 2026 announcement of "A complete guide to building skills for Claude." Skills let people teach Claude a workflow once and have it applied consistently. Anthropic said that since launching Skills in October it had seen strong interest from four groups: developers who want Claude to follow specific workflows consistently; power users automating repeatable tasks like document creation or research processes; teams looking to standardize how Claude operates across their organization; and MCP connector builders pairing their integrations with reliable workflows. Hana's lab matches both the power-user and team descriptions.